To learn how many output tokens a streamed Claude API response used, a Ruby program reads the number from the finished message. Two steps are involved in the Ruby SDK: obtain the accumulated message, which waits until the stream ends, and then look at its usage. The calls are `stream.accumulated_message` and `message.usage.output_tokens`.

```ruby
stream = client.messages.stream(
  model: :"claude-opus-5-6",
  max_tokens: 64000,
  messages: [{ role: "user", content: "Write a haiku" }]
)
stream.text.each { |text| print(text) }

message = stream.accumulated_message
puts message.usage.output_tokens  # final usage
```